**Session titles served by Sonnet or the main model behind a gateway**

Background work in Claude Code, session titles for instance, can show up at a gateway as requests for the default Sonnet model, or for the main model after one has been selected. That pattern belongs to clients connected with `CLAUDE_CODE_USE_BEDROCK=1` or `CLAUDE_CODE_USE_VERTEX=1`, which speak the Amazon Bedrock or Agent Platform format. A developer who wants a specific model for these tasks pins it with `ANTHROPIC_DEFAULT_HAIKU_MODEL`.